**`encrypted_content` showed up in my compaction block**

Q: Our shared client sends every beta header we use, `task-budgets-2026-03-13` included. On message threads, the `compaction` block now sometimes has a value in `encrypted_content`. Is that harmless?

A: It breaks thread storage. The task budgets header shouldn't be sent on a Claude API message thread that uses the `compact_20260112` edit (threshold compaction, in beta). With that header present, the block might come back with `encrypted_content` filled in. A create request containing such a block is served, so you get a reply, but the API doesn't store it.

Remove the header for these threads and keep `message-threads-2026-08-12` and `compact-2026-01-12`, which the thread needs on every request. Where task budgets are a real requirement, send that conversation without `thread`.